A sales manager likes to speak his instructions to Claude in Office instead of typing them. A colleague on the help desk, watching network traffic during a call about his headset, asks why his login token shows up going to two different Anthropic addresses.

Both destinations are expected in Claude for M365 when the user signs in with a Claude account. The Claude account token goes to `claude.ai` with feature-flag requests, which are the requests the add-in sends to ask which features to show. It also goes to Anthropic's server at `pivot.claude.ai` while the user dictates. That server uses the token to open the connection to Anthropic's transcription service. The dictated audio streams through `pivot.claude.ai` to the transcription service, and the transcribed text returns the same way.